Sequential tools is Pattern 2 in the plugin-dev toolkit's tool-usage reference for Claude Code plugins, and it chains multiple MCP (Model Context Protocol) tool calls. The reference's example searches for existing items, creates a new one if nothing is found, adds metadata, and returns the final item ID.

```markdown
Steps:
1. Search for existing items: mcp__plugin_api_server__search
2. If not found, create new: mcp__plugin_api_server__create
3. Add metadata: mcp__plugin_api_server__update_metadata
4. Return final item ID
```